**Three categories of Claude-powered agents at Lindy**

At Lindy, an AI-powered automation platform, Claude powers agents in three main categories, according to Anthropic's case study. Agents in go-to-market workflows handle initial outreach and qualification. Customer support agents resolve routine queries. Agents acting as executive assistants take care of scheduling and information synthesis. In each category the agents work alongside human teams.